**Can I validate my Google Cloud federation config for the Claude API from my laptop, or does it have to happen on the instance?**

Run the check from inside the workload, where the metadata server issues the identity token for the attached service account. This command fetches the token and decodes its claims:

```bash
curl -sS -H "Metadata-Flavor: Google" \
  "http://metadata.google.internal/computeMetadata/v1/instance/service-accounts/default/identity?audience=https://api.anthropic.com&format=full" \
 | jq -rR 'split(".")[1] | gsub("-";"+") | gsub("_";"/") | @base64d | fromjson'
```

Confirm three claims in the output. `iss` should be `https://accounts.google.com`, `aud` should be `https://api.anthropic.com`, and `email` should match the value in your Workload Identity Federation rule. Once they line up, run the token exchange at `POST /v1/oauth/token`. Success returns an `access_token` beginning with `sk-ant-oat01-` and an `expires_in` value in seconds.